A new plant manager runs the morning report for the first time. His exports cover two weeks, he asked about a single day, and he finds many records in the output instead of one.

This is how the morning-plant-pulse skill in Anthropic's Claude for Manufacturing plugin works. Its compute engine, `pulse_compute.py`, writes `day_records.json` with one record per production day that the exports cover. Each record has every field of the contract `shared/contracts/pulse-day-record.md` and is keyed `<site>_<YYYY-MM-DD>`, the site followed by the date. The day he asked for, which the engine takes from an option such as `--day 2026-08-31`, has `backfilled: false`. All the other records are the first-run back-fill. To find the requested day among them, he can look for its date in the key or for `backfilled: false`.